**`heartbeatMs` (MCP Events extension)**

`heartbeatMs` is the push-stream heartbeat interval, in milliseconds, in the Model Context Protocol Events extension (SEP-3415, created 2026-10-05). A client MAY suggest a value in the `events/stream` params, for example `"heartbeatMs": 15000`. The server grants a value in the same field on every `notifications/events/active`, and that grant is authoritative. Suggestions outside the server's own bounds are clamped. With no suggestion the server chooses, and 30 seconds is the recommended default. A heartbeat is sent whenever the granted interval passes without any other message on the stream.